A museum's cataloguing agent on `claude-opus-5-6` edits object records in a web database. Its developer expected each click request to contain a CSS selector string and can't find one.

The browser use tool (`browser_toolset_20260801`) expresses location differently. Any member tool that acts on a spot in the page receives a `target` object, and its `type` field says which of two shapes it is. A `RefTarget` names an element that `read_page` or `find` labelled earlier. A `CoordinateTarget` gives integer `x` and `y` values in viewport pixels.

```json
{ "target": { "type": "ref", "ref": "ref_2" } }
```

```json
{ "target": { "type": "coordinate", "x": 412, "y": 230 } }
```

The application's handler should branch on `target.type`. In the member tool tables, a parameter typed `Target` accepts both shapes, so the handler for such a member needs both branches.